**We use PingFederate, not PingOne. What's the outline for Claude SSO?**

Three steps form the general approach for single sign-on (SSO) on Claude Team plans, Enterprise plans, and Console organizations:

1. Create a new SP Connection (SP stands for service provider) using the SP metadata from the WorkOS setup flow, found in Claude's Identity and access settings.
2. Configure the Attribute Contract to include `email`.
3. In the Adapter Mapping, map the email attribute to the person's primary email field.

Treat this as an outline, since PingFederate configurations vary significantly by version and deployment. You need PingFederate Admin access, and Claude's Support team can give PingFederate-specific guidance. SCIM provisioning is an additional step, available on Enterprise plans and eligible Console organizations only.